The auxi plugin for Claude includes a brand check for PowerPoint decks. Using it, Claude compares a presentation with the organization's brand guidelines and then corrects fonts and colors that are off-brand, meaning those that depart from the guidelines. The work happens in the presentation the user has open, through the auxi add-in for PowerPoint.